Swapping one model name looked like the entire upgrade for a supply-chain forecasting notebook moving from Claude Opus 4.8 to Claude Opus 5.6. The reviewer asks which unstated settings come along with the old name.

Two of them change, both related to thinking. First, the effort parameter, which steers how much the model thinks, defaults to `high` for Claude Opus 4.8 on the Claude API and to `medium` for Claude Opus 5.6. The notebook never set effort, so its requests move to the lower default; the author should pick an effort level deliberately. Second, Claude Opus 4.8's thinking mode is "Adaptive", while Claude Opus 5.6's is "Adaptive (always on)". Adaptive thinking lets the model decide how much to think.

Size limits carry over untouched. Both models have a 1M-token context window and 128K tokens of max output.